A power cut hits a research vessel's computer room in the middle of the nightly update job. Aiko, the ship's technician, finds one Ubuntu workstation with Claude Desktop half upgraded.

The workstation gets the offline package of Claude Desktop on third-party (3P) from the vessel's own apt repository, through four commands scheduled daily as root: `dpkg --configure -a`, `apt-get update`, an `apt-get install` upgrade of `claude-desktop`, and `apt-get clean`. Those commands finish an interrupted update the next time they run.

The exception is a repository that no longer holds the new version. Aiko then runs this on the device:

```bash
sudo apt-get install --reinstall claude-desktop
```

The command puts back the version that the device had before the update. For that reason she keeps the earlier version in the repository until every device has the new one.